**What does a bias check on Claude's ticket routing look like in practice, and how big a gap between customer groups is too big?**

The criterion is named bias mitigation, and it measures how fair Claude's routing is across customer demographics. In practice, you audit routing decisions for potential biases and compare routing accuracy from one customer group to the next.

The goal is consistent accuracy across all customer groups, within 2–3 percent. A pair of groups at 93 and 92 percent sits inside that band, while a pair at 93 and 85 percent does not. Audits should happen regularly, so schedule them as recurring work instead of a single pre-launch review.